Claude Opus 5.5 delivers its financial model as downloadable spreadsheets. One can contain, for example, adjustable inputs, Monte Carlo results, a Roth conversion schedule, a withdrawal sequence and year-by-year tax projections. The user can open the file in Claude for Excel and continue working there, changing an assumption, testing a new scenario or extending the projections without rebuilding anything from scratch.